Text that appears in a web page or an image can lead Claude into mistakes, or even override a developer's instructions, when Claude is controlling a desktop through the Messages API. The risk exists because computer use has Claude respond to whatever the screen shows. To keep one bad click or typed entry from doing much damage, run the desktop in a dedicated container or virtual machine, and put nothing in it beyond what the task requires.